**Telling Claude Code where a marketplace plugin comes from**

Each plugin listed in a marketplace needs a location to fetch from. Claude Code accepts a relative path or one of six object types: `github`, `url`, `git-subdir`, `npm`, `archive`, or `command`. A relative path is a plain string, while the others are objects that name their type in an inner key. Both the outer field on the `marketplace.json` entry and that inner key are called `source`.

```json
{ "name": "formatter", "source": { "source": "github", "repo": "your-org/formatter" } }
```